**Telling a tool request from a final answer in MCP sampling**

An MCP server that sent a tool-enabled `sampling/createMessage` request can get back either a request for tool calls or a finished reply. The finished reply is an assistant message whose `content` has `type: "text"`; the server processes it and may carry the conversation on. The `stopReason` field shows which kind arrived:

```json
"stopReason": "toolUse"
```

means that the LLM wants tools called, and

```json
"stopReason": "endTurn"
```

accompanies the final text. Such requests go only to clients with `sampling.tools`. Protocol version `2026-07-28` deprecates sampling, so new implementations SHOULD NOT start using it.